Fatima is fitting out a lobby display for a co-working space with a modest Linux box. She would like to show a live call without spending effort turning every incoming picture into red, green and blue values first.

According to the Zoom plugin's Video SDK Linux guide, in Anthropic's knowledge-work-plugins repository, SDL2 offers exactly that advantage: "SDL2 supports YUV textures natively - no RGB conversion needed!" Zoom's Linux SDK has no Canvas API and delivers raw video as YUV420 frames, with separate Y, U and V planes. The guide's Qt and GTK examples call `ConvertYUV420ToRGB` on every frame, but its SDL2 example hands the three planes straight to a texture created with `SDL_PIXELFORMAT_IYUV`.

The guide labels SDL2 the lightweight option, rates the SDL2 YUV texture method as very fast and simple, and recommends SDL2 or OpenGL for performance-critical apps.